The ppt-template-creator skill in Anthropic's anthropics/financial-services repository reports a template's measurements in inches. Its python-pptx code gets there by dividing each raw value by 914400. The division applies to the slide dimensions, `prs.slide_width` and `prs.slide_height`, and to the four values of a placeholder `ph`: `ph.left`, `ph.top`, `ph.width` and `ph.height`.

```python
print(f"Dimensions: {prs.slide_width/914400:.2f}\" x {prs.slide_height/914400:.2f}\"")
left = ph.left / 914400
top = ph.top / 914400
width = ph.width / 914400
height = ph.height / 914400
```